**Q: My researcher agent kicks off a writer agent through Claude API calls from a `limited` sandbox. The writer must never see the researcher's vault credentials. Would multiagent orchestration do?**

Not for that design. Claude Managed Agents (beta) offers multiagent orchestration as a substitute for sandbox calls that pass work between agents, but only when two conditions both hold. The agents must be able to run in the session's organization, which is the organization that runs the session. They must also be able to safely share one sandbox, with its files and its vault credentials. Your writer fails the second test.

Choose another route. If the researcher needs the writer's output during the session, expose a narrow custom tool that your application runs and whose input it checks. Otherwise, make the calls from your own machine, CI or servers.